**We've bumped the Zoom iOS Meeting SDK several times. I assume backgrounding and audio interruptions only need another test pass on major upgrades?**

Not according to the Zoom plugin, the partner-built Claude plugin for Zoom integrations in Anthropic's knowledge-work-plugins repository. Its iOS Meeting SDK versioning reference says to "Re-test background/audio interruption flows every upgrade," and it makes no exception for smaller releases. Those flows cover what your app does when it goes to the background or when its audio is interrupted.

There is a second check as well. On upgrades, the reference advises re-verifying category and protocol method availability, meaning you confirm that the SDK methods declared in categories and protocols are still there in the new release. Both checks sit alongside its advice to pin the exact SDK package release.